Chen is writing a program that drives Claude Code without a person at the terminal. His program sometimes switches models while Claude is partway through a long piece of work, and he needs to know when the switch takes effect.

Claude Code 2.1.212 changed this timing for headless and SDK sessions. A `set_model` control request, the request that changes a session's model, is applied mid-turn. The next model round-trip uses the new model, instead of waiting for the next turn as before.

In practice, Chen sends `set_model` during a turn, and the following round-trip to the model within that turn goes to the newly chosen one. If his code was written on the assumption that a switch waits until the current turn ends, that assumption stopped holding in 2.1.212 for headless and SDK sessions.